**Our design doc says "upload each PDF once, reference by `file_id` everywhere." We deploy Claude on Bedrock and Microsoft Foundry. Will that plan hold?**

Only partly. Amazon Bedrock and Amazon Bedrock (bedrock-runtime) accept base64 sources only, so on those platforms the PDF has to be encoded into the request, and neither `file_id` nor URL sources are an option. The same base64-only rule applies to Claude Models on Google Cloud (Google managed), should you add it later.

On Microsoft Foundry, a `file_id` source (a reference to a file uploaded through the Files API) requires a Hosted on Anthropic deployment. Check which deployment type you have before relying on it. PDF support itself is stable on all of these platforms; the differences concern how the file is delivered.